`ListToolsResult` is the result a server returns for a `tools/list` request in the Model Context Protocol (MCP) 2026-07-28 schema. Four fields are required: `resultType` (string), `ttlMs` (number), `cacheScope` (`"public"` or `"private"`) and `tools` (an array of `Tool`). Two are optional: `_meta`, a `ResultMetaObject`, and `nextCursor`, a string. An index signature allows further keys.

```typescript
interface ListToolsResult {
  _meta?: ResultMetaObject;
  resultType: string;
  nextCursor?: string;
  ttlMs: number;
  cacheScope: "public" | "private";
  tools: Tool[];
  [key: string]: unknown;
}
```